# Anatomy of a tool class in the Ruby MCP SDK

With the Ruby MCP SDK (the `mcp` gem, version 1.6.0 or higher, on Ruby 3.4 or higher), a Model Context Protocol (MCP) tool, meaning a function that an LLM can call, is a subclass of `MCP::Tool`. Class-level declarations describe the tool, and one method does the work. The example weather server, which reads from the National Weather Service, shows each part.

**Identity and inputs.** `GetForecast` names itself and states what it accepts:

```ruby
tool_name "get_forecast"
title "Get Weather Forecast"
description "Get weather forecast for a location."
annotations(**WEATHER_TOOL_ANNOTATIONS)
input_schema(
  properties: {
    latitude: { type: "number", minimum: -90, maximum: 90, description: "Latitude of the location" },
    longitude: { type: "number", minimum: -180, maximum: 180, description: "Longitude of the location" }
  },
  required: ["latitude", "longitude"]
)
```

`WEATHER_TOOL_ANNOTATIONS` is a frozen hash of hints for hosts: `read_only_hint: true`, `destructive_hint: false`, `idempotent_hint: true` and `open_world_hint: true`. The sibling tool, `get_alerts`, needs a single required string named `state`. Setting `minLength: 2` and `maxLength: 2` holds it to the length of a two-letter US state code such as CA or NY.

**Outputs.** A second declaration, `output_schema(...)`, gives the shape of the structured result. It is written like `input_schema(...)`, with JSON Schema-style `properties:` and `required:`.

**Logic.** The work goes in a class method named `call`, placed inside `class << self`. Every input property arrives as a keyword argument, followed by `server_context: nil`, so the two signatures are `def call(state:, server_context: nil)` and `def call(latitude:, longitude:, server_context: nil)`.

**Result.** A tool that has an output schema answers in two forms at once, as `get_alerts` does:

```ruby
MCP::Tool::Response.new(
  [{ type: "text", text: text }],
  structured_content: { alerts: alerts }
)
```

The first argument carries text for the model, and `structured_content` carries matching JSON for applications.